A distributor has ignored three invoices, and the manufacturer's counsel wants to send a formal letter insisting on payment. She would like the facts gathered properly before any wording is chosen.

Anthropic's `litigation-legal` plugin, part of the claude-for-legal repository, splits the job into two skills. First, `demand-intake` adaptively gathers context for the demand letter: parties, facts, leverage and privilege filters. Then `demand-draft` runs an FRE 408 (Federal Rule of Evidence 408) / privilege gate before it drafts anything.

```
/litigation-legal:demand-intake [title]
/litigation-legal:demand-draft [slug]
```

The draft comes out as a `.docx` with `[CITE:___]` placeholders, which mark spots where legal authority is needed and which counsel fills or confirms before sending. `demand-draft` also writes a post-send checklist and offers to create a matter. A draft with unresolved markers is not final, however polished it reads.